When the author of an MCP (Model Context Protocol) server wants to hand clients a ready-made set of user and assistant messages, the feature for that job is called a prompt. The server holds the definition, and a client puts the messages to use. Because the messages are written in advance, the author should polish them, test them well, and keep them tied to what the server as a whole is for.